`<artifactId>anthropic-java-mcp</artifactId>` brings the Anthropic Java SDK's client-side MCP helpers into a Maven project, as the second of two `<dependency>` entries. The first entry is `anthropic-java`. They share the groupId `com.anthropic` and a single version, 3.27.0 in this example. To install a different add-on, keep the layout and put that add-on's artifact name where `anthropic-java-mcp` stands.

```xml
<dependency>
    <groupId>com.anthropic</groupId>
    <artifactId>anthropic-java</artifactId>
    <version>3.27.0</version>
</dependency>
<dependency>
    <groupId>com.anthropic</groupId>
    <artifactId>anthropic-java-mcp</artifactId>
    <version>3.27.0</version>
</dependency>
```